After an agent gains a new version in the Claude Managed Agents beta, which version does the next session use? If the CreateSession request identifies the agent by ID alone, as a string like `"agent_abc123"`, the session uses the latest one. If the request sends an object shaped `{type: "agent", id, version}`, the session uses the version named there. Both values go in the same required field of the request body, `agent`.